At a newspaper publisher, a backend developer is adding a route that will approve or block staff requests to Claude. He wonders which path Anthropic expects, and his web framework redirects URLs that lack a trailing slash.

With Inference hooks, a Claude Enterprise feature in which Anthropic sends an HTTPS `POST` to your AI security server for an allow or deny verdict, the whole URL that the administrator configures is the endpoint. Anthropic adds no fixed path suffix, so he can pick any path that suits his server, such as `https://hooks.example.com/verdicts/`.

The redirect is the part to fix. The configured URL must be the final destination, and the server must respond without redirects. If his framework serves the route only with the trailing slash, the administrator should enter the URL in exactly that form.